**Writing the `description` of a Claude API tool**

The `description` field explains a tool to Claude, and extreme detail in it is by far the most important factor in tool performance. Aim for 3–4 sentences at minimum, and go longer for a complex tool. Cover what the tool does, when it should and should not be used, what each parameter means and how it changes the tool's behavior, and any important caveats or limitations, such as information that the tool does not return.